**Worked example: P/E ratios under the S&P Global `earnings-preview-single` skill**

The `earnings-preview-single` skill in the S&P Global plugin of Anthropic's `anthropics/financial-services` repository requires two price-to-earnings (P/E) ratios in its competitor comparison table. LTM means Last Twelve Months and NTM means Next Twelve Months. The Ratio Nomenclature Rule allows only these labels on valuation ratios and bans the words "trailing" and "forward". All figures below are made up, for a hypothetical company with a share price of $140.

**Step 1: LTM earnings per share (EPS).** LTM ratios sum the most recent 4 reported quarters: 1.10 + 1.20 + 1.25 + 1.45 = 5.00.

**Step 2: verify.** The Calculation Integrity Rule requires each step to be written out and each intermediate result checked before it is used. The running totals are 2.30, 3.55 and 5.00, so the sum holds. In case of doubt, the rule says to recompute from raw data.

**Step 3: LTM P/E.** 140 / 5.00 = 28.0x.

**Step 4: NTM EPS.** NTM ratios sum the next 4 quarterly consensus mean EPS estimates from `get_consensus_estimates_from_identifiers`. A single annual figure is not a permitted substitute. Here, 1.30 + 1.35 + 1.45 + 1.50 = 5.60, confirmed by running totals of 2.65, 4.10 and 5.60.

**Step 5: NTM P/E.** 140 / 5.60 = 25.0x.

**Step 6: link both results.** The strictly enforced Hyperlink Rule has every claim, numeric or qualitative, point to its Appendix entry, with a sequential reference ID for each unique claim:

```html
<a href="#ref-1" class="data-ref">28.0x</a>
<a href="#ref-2" class="data-ref">25.0x</a>
```

These links appear in navy with no underline until hover, when a dotted underline shows.